**Q: I thought the November 20, 2026 session change only touched List User Activity. Do the connector, skill, and plugin endpoints need a caveat too?**

They do. The change to how the Claude Enterprise Analytics API counts sessions in Chat and Cowork unified reached beyond that endpoint. In Get Connector Usage, `individual_auth_distinct_user_count` and `managed_auth_distinct_user_count` could leave out some users of chats that the change had reached, making both lower. Other counts from the connector, skill, and plugin usage endpoints could be higher or lower.

A fix announced on November 23, 2026 restored most of those users for most organizations. It applied to data for November 19, 2026 (UTC) and later, and did not recount earlier days.